When the opening rounds on a mathematics problem yield neither a complete proof nor a complete disproof, effort is concentrated on the gap. Nearly every question in a round, with no more than two exceptions, targets the single statement the proof still lacks, and higher-effort workers answer them. In the siege skill of the math-proof plugin for Claude Code, this phase begins at round ESC_ROUND, and the setting that limits its questions per round is WAVE_DEEP.